Identity-based isolation is the primary control for containing compromised agents in Anthropic's guide "Zero Trust for AI agents". It is enforced at the receiving end: every workload carries its own cryptographic identity, and each service accepts connections only from the specific callers its policy names. Network segmentation can still reduce blast radius and noise, but the guide treats it as a backstop, because an attacker who can reach a segment boundary will pivot through it if services on the other side accept any caller from that network.